Finding out what an Uber ride between two places in the United States will cost, and what the timing looks like, is the job of a plugin listed in the Claude marketplace. According to its listing, the fare estimates are accurate and real-time, and price and time estimates are available for any ride option. The plugin carries the name Uber.